**Q: A generated client turned `status` and `product_surface` into closed enums for the Claude Compliance API's remote sessions. Good enough for production?**

Loosen it first. Remote sessions are the cloud sessions returned by `GET /v1/compliance/apps/sessions/remote`, an endpoint available only to Claude Enterprise organizations. New statuses and product surfaces continue to ship, so a closed enum breaks when an unfamiliar value arrives.

Treat both fields as strings, allow `product_surface` to be `null`, pass unrecognized values through unchanged, and ignore fields that your handler doesn't expect. In Python, that can look like this:

```python
def to_row(session):
    return {
        "id": session["id"],
        "status": session["status"],                    # kept as returned
        "product_surface": session["product_surface"],  # string or None
    }
```

Any additional keys on the session object are simply not read.